An engineering lead runs Claude Code through Bedrock and has fixed the team's Opus version in the environment. One morning a colleague mentions that the menu of models now shows older versions as well, and the lead would rather offer a short, chosen selection.

Claude Code 2.1.345 (December 10, 2026) changed the `/model` command on Bedrock and Vertex to also list versions older than one pinned with a setting such as `ANTHROPIC_DEFAULT_OPUS_MODEL`. The longer menu is therefore expected on those two providers, and it suits a developer who wants to pick an earlier version than the pinned one. For a lead who wants control over what appears, the setting to use is `modelPicker`, which sets your own list for `/model`.